**`reclaimOlderThanMs` on the work poller**

`reclaimOlderThanMs` is the TypeScript name of a work poller option for self-hosted environments in Claude Managed Agents (beta). Python spells it `reclaim_older_than_ms`, and Go spells it `ReclaimOlderThanMs`. It takes milliseconds. The poller reclaims any work item that was claimed but not acknowledged within that period. For instance, a value of 30000 would reclaim items that went 30 seconds without acknowledgment.